Piping a download into a shell isn't how two developers of a sheet-music practice app like to add tools. One manages her Mac with Homebrew, and the other prefers compiling Go programs himself. Both need the latest `ant` CLI to sign in with the `org:admin` scope and manage their Claude Console organization.

On macOS, Homebrew handles it:

```bash
brew install anthropics/tap/ant
```

Installing from source requires Go 1.26.11 or later:

```bash
go install github.com/anthropics/anthropic-cli/v2/cmd/ant@latest
```

The binary lands in `$(go env GOPATH)/bin`. If that directory is missing from his `PATH`, he adds it:

```bash
export PATH="$PATH:$(go env GOPATH)/bin"
```

Running `ant --version` afterward shows each of them the installed version, which should match the newest release on the `anthropics/anthropic-cli` GitHub releases page.